**Why does Claude chip away at a few items instead of everything?**

*I gave Claude Opus 5.6 a forty-item backlog and it keeps working on two or three at a time. I expected a broad sweep. Is something wrong?*

That pattern is how Claude's latest models, Claude Opus 5.6 among them, handle long-horizon reasoning, meaning work that stretches over an extended session. They keep their bearings through incremental progress, moving a few things steadily forward instead of attempting the whole list at once. The strength behind this is state tracking, and it is most visible when a task spans several context windows or iterations. Claude works on the task, saves its state, and carries on in a fresh context window, so your backlog doesn't have to be finished in one.